# How to configure a single Claude Code mod test

Use these steps when one test for a Claude Code mod needs a longer time limit or a particular configuration. They apply to TypeScript test files that use the `claude-code/testing` kit.

**1. Add an object between the name and the body.** The call takes the shape `test(name, { timeoutMs, options }, body)`. A third field, a `plugins` array, is also accepted and is used for testing a policy mod.

**2. Set `timeoutMs` if the default is too short.** The value is in milliseconds and defaults to 5000. A test that exceeds its limit fails with an error such as `timed out after 5000 ms`.

**3. Put configuration in `options`.** These are the `userConfig` values, meaning the settings that the mod's manifest declares, for the mod under test. They arrive in the mod's `register(on, options)` function. Any value you leave out is filled from the manifest's defaults.

**4. Fire an event and check the reply.** The test below is for a mod whose manifest declares `greeting` in `userConfig` and whose `/hello` command answers with that value. It sets `greeting` to `yo` and allows 10 seconds:

```typescript
import { expect, test } from 'claude-code/testing'

test('greets with the configured word', { options: { greeting: 'yo' }, timeoutMs: 10000 }, async ($, on) => {
  const answer = await $.command.run({ command: 'hello', args: '' })
  expect(answer.text).toBe('yo')
})
```

The mod loads at the first call on `$`, here `$.command.run`. At that point `register` gets `{ greeting: 'yo' }` together with the manifest's other defaults.

**5. Run it.** From the plugin directory, run `claude plugin test` in your shell.